Instruction sources in the Claude Tag API give the order of the levels whose text makes up a channel's combined `instructions`, but they mark no boundaries within that text. The list therefore can't be used to cut the joined instructions back into each level's part. For one channel's or workspace's own text, read that level's stored values. The text in the organization's Slack defaults is viewed in claude.ai. The Claude Tag API is in beta and serves Claude Enterprise organizations only.